**If a Claude Managed Agents session crosses its budget in the middle of a model response, does the response get cut off?**

It doesn't. Claude Managed Agents (beta) enforces a session budget between model requests, so a request already in progress runs to completion even when it carries the total over `max_list_cost`. After that, the session issues no new model requests, pauses, and goes idle with the stop reason `budget_reached`.

The budget is still a hard ceiling, but this timing has a side effect: the session's final list cost can land a fraction past the cap. With an `amount` of `"500"`, which is $5 because the unit is US cents, the closing figure may be slightly more than $5.